**Finding sign-outs in the compliance activity feed**

Signing out of a single session and signing out of every session are both covered by one activity type in Anthropic's Compliance API. There is no need to request two types to see both cases. In responses the record is a `UserLoggedOut` object, and its `type` value, `user_logged_out`, is what goes in the filter:

```
GET /v1/compliance/activities?activity_types[]=user_logged_out
```